`claude_insights_report_deleted` appears in the Claude Compliance API activity feed (`GET /v1/compliance/activities`) when an archived Smart Report, an aggregate analysis of the organization's usage, is permanently deleted and its document removed. The deletion is done by an organization admin or by the delegate who ran the report (a member allowed to run reports on a limited scope). The activity's `purge_confirmed` field tells whether the report was also removed from the organization's report list.